**A fresh provider release broke an argument we've used for months. Can we stop surprise upgrades?**

*Our pipeline picked up a newer Anthropic Terraform provider, and a resource block that worked last week now needs edits. Is that expected, and how do we control the timing?*

It can happen. The Anthropic Terraform provider is in beta, so its resource types and their arguments can change in ways that require updates to your configuration. The way to control the timing is to commit the Terraform lock file to your repository. With the lock file committed, you choose when to take a new provider release. You can then schedule the upgrade for a day when someone is free to make whatever configuration edits the new release requires.